**Building a team of specialists in Claude Managed Agents**

Claude Managed Agents (beta, header `managed-agents-2026-04-01`, which the SDK sets automatically on `client.beta.agents` and `client.beta.sessions` calls) lets one agent, the coordinator, delegate work to other agents within a single session. The agents it may call are named in its roster, which is part of the coordinator's `multiagent` setting.

A specialist needs no special type. It is a regular agent, created in Python with `client.beta.agents.create` and given a `name`, `description`, `model`, `system` prompt and `tools`. Order matters: specialists come first, because the coordinator's roster refers to them by the `.id` that creation returns.

Every agent carries its own model. An engineering team can therefore put the lead on `claude-opus-5-6` while a concurrency reviewer and a test writer both use `claude-sonnet-5-6`.

Assuming `reviewer` and `test_writer` already exist, the lead is created like this (tools omitted):

```python
lead = client.beta.agents.create(
    name="Engineering lead",
    description="Plans and makes code changes and integrates specialist reports. A copy can be spawned to own one independent change.",
    model="claude-opus-5-6",
    system="Make the change yourself, then delegate review and testing.",
    multiagent={"type": "multiagent_20261001",
                "subagents": {"type": "enabled", "predefined_agents": [reviewer.id, test_writer.id, {"type": "self"}],
                              "inline_agents": {"type": "disabled"}},
                "workflows": {"type": "enabled", "predefined_agents": [reviewer.id],
                              "inline_agents": {"type": "disabled"}}},
)
```

The last entry in the subagent list, `{"type": "self"}`, is not an ID. It allows the coordinator to spawn a copy of itself alongside the specialists, which suits a case such as handing one independent code change to a second lead.